**Claude Code: what it is and where it runs**

Claude Code is a coding agent, meaning it reads a repo, edits files and runs commands. It appears as the "Code" tab in Claude Desktop and also runs in the terminal. Extensions bring it to VS Code and to JetBrains IDEs such as IntelliJ and PyCharm, with the same features embedded in the editor. Chat in Claude, on the web, in Claude Desktop or on mobile, runs on the same models but is built for conversations and one-off questions.